# Handover letter to the next owner of our scheduled agents

Dear colleague,

You are inheriting six scheduled deployments, the Claude Managed Agents resources that start agent sessions on a cron schedule. Ours run on Claude Models on Google Cloud (Anthropic managed). The feature is in beta on every model, there as well as on the Claude API and Claude Platform on AWS, and it requires the beta header `managed-agents-2026-04-01`.

I created all six, and my Google Cloud access will be revoked on Friday. That won't stop them. On this platform a deployment goes on running after its creator loses access, until somebody pauses or archives it.

Choose between those two with care. In the Python SDK:

```python
client.beta.deployments.pause(deployment.id)    # can be unpaused later
client.beta.deployments.archive(deployment.id)  # terminal
```

An archived deployment's schedule is over, and the deployment can no longer be modified. If you might want one back, pause it.

You can also archive a deployment without meaning to, by touching its agent. Archive the agent and the deployment is archived in that same operation. Delete the agent and the deployment lasts until its next scheduled trigger, which detects the missing agent and archives it. No deployment run is recorded either way, so the run history won't explain what happened.

Editing an agent has the opposite surprise: the deployment doesn't follow. Each deployment keeps the one agent version it runs. When you change an agent, for example to leave a retiring or retired model, update the deployment and pass the same agent ID again in `agent` (`Agent` if you work in C# or Go). That moves it to the latest version. If the deployment is paused at that point, unpause it.

Good luck with them.